**I figure the litigation-legal plugin tracks the current matter in some hidden state file. Which file is it?**

There is no separate state file. The `matter-workspace` skill in Anthropic's litigation-legal plugin treats one line as the single source of truth: `Active matter:`, found under the `## Matter workspaces` heading in the practice-level CLAUDE.md at `~/.claude/plugins/config/claude-for-legal/litigation-legal/CLAUDE.md`. Switching matters with `/litigation-legal:matter-workspace switch <slug>` simply edits that line. To find out which matter is active, read that line in the practice profile rather than searching the `matters/` folder for a state record.